**Q: I assume both iOS and Android have a dedicated "join webinar" call in the Zoom Meeting SDK. True?**

Only iOS does, going by the webinars reference in the Zoom plugin for Claude from Anthropic's knowledge-work-plugins repository. iOS fills a `ZoomSDKJoinWebinarParam`, setting `webinarToken` if the user registered, and passes it to `meetingService.joinWebinar(with:)`.

```swift
let joinParam = ZoomSDKJoinWebinarParam()
joinParam.webinarNumber = webinarNumber
joinParam.userName = "Attendee"
joinParam.userEmail = "attendee@example.com"
joinParam.webinarPassword = password
joinParam.webinarToken = registrantToken  // If registered

meetingService.joinWebinar(with: joinParam)
```

Android reuses the API it uses for meetings, with the webinar ID in `meetingNo` of a `JoinMeetingParams` object.

```kotlin
val joinParams = JoinMeetingParams().apply {
    meetingNo = webinarId
    displayName = "Attendee"
    password = webinarPassword
}

meetingService.joinMeetingWithParams(context, joinParams, JoinMeetingOptions())
```